A lab technician at a university manages a shelf of mismatched machines: two older Macs, a Windows Server box, a few Ubuntu desktops and a small Alpine container host. Students have asked to run Anthropic's terminal coding assistant, and she needs to know which machines qualify before she promises anything.

Claude Code publishes a minimum version for each operating system that it supports:

- macOS 13.0 or later
- Windows 10 1809 or later, or Windows Server 2019 or later
- Ubuntu 20.04 or later
- Debian 10 or later
- Alpine Linux 3.19 or later

She checks each machine against these numbers. A Mac still on macOS 12 falls below the line, and so does a desktop on Ubuntu 18.04. The server running Windows Server 2019 qualifies, as does the container host once it is on Alpine 3.19.